Quiet Compliance API alerts should not be the only basis for trusting a Claude Enterprise MCP tunnel's certificate authorities (CAs). The organization also needs to confirm directly that every trusted CA has an explanation, once after setup and again on a recurring schedule. It does so by gathering the CA fingerprints in use, resolving any CA no one can explain, and matching everything against the list labeled **Certificates** on the tunnel's page.